**Q: I can't sign in to the old Claude Science desktop app anymore, and months of my conversations are in there. Is there any way to read them?**

Yes. Access to the standalone Claude Science app ended on December 16, 2026 (January 8, 2027 for Enterprise), but your chats remain on the computer or server where you used it. The recommended way to read them is to add them to Claude at claude.ai/move-claude-science, which doesn't require the app. On Team and Enterprise, your admin may need to allow that first.

If you can't add them, there is a fallback. Provided you're allowed to use Claude Code with those chats, Claude Code can read them and save them on your computer, along with copies of your files.